Suppose one service calls `claude-opus-4-5-20251101` while another in the same Claude organization calls `claude-opus-4-7`. In the sample response from the Rate Limits API endpoint `/v1/organizations/rate_limits`, both count against the same `requests_per_minute`, `input_tokens_per_minute` and `output_tokens_per_minute` limits, and so do `claude-opus-4-5`, `claude-opus-4-6` and `claude-opus-4-8`. All five appear in the `models` list of one `model_group` entry, whose `display_name` is "Claude Opus 4.x". Membership isn't fixed, since `models` changes when Anthropic moves a model between groups.